To see how long each phase of Claude Code's startup takes, look for the `startup_timing` object in the first `init` message. It appears when the environment variable `CLAUDE_CODE_EMIT_STARTUP_TIMING` has the value `1`. The feature needs v2.1.274 or later, plus one of two ways of running: the Agent SDK, or the CLI flags `--print`, `--output-format stream-json` and `--verbose` in combination.

```powershell
$env:CLAUDE_CODE_EMIT_STARTUP_TIMING = "1"
claude --print --output-format stream-json --verbose
```